Hand-editing JSON files under `~/.config/anthropic` had become a habit for Tomasz, who builds a tenant-messaging tool for property managers and calls the Claude API with the `ant` command-line tool. Whenever he needed to see or change the settings behind a saved sign-in, he opened the config file in an editor and hoped not to break it.

The CLI has commands for this job. It stores each sign-in under a profile, and the `ant profile` subcommands inspect and edit profile state directly: `list` shows the profiles, `get` shows one profile's state, and `set` changes one key.

```bash
ant profile list
ant profile get --profile other-ws
ant profile set workspace_id wrkspc_01... --profile other-ws
```

One caution applies to the last line. Setting `workspace_id` records the target workspace in the profile config without rebinding credentials already issued, so Tomasz has to run `ant auth login` again under that profile afterward.